An empty `mail.recipients` list stops a self-hosted Claude Managed Agents server from starting. The list holds the addresses that get email from risk detection, the feature that flags risky agent sessions. To take one person off, an administrator removes that address from `mail.recipients` and applies the change. To end all risk detection email, remove the whole `mail` section from the settings file instead of clearing the list.